**Image placement and server-side context editing**

Server-side context editing on the Claude API can clear old tool results, and the images inside them go too. That makes the `tool_result` of the generating or fetching tool a location from which an image can be removed with no client edit. A plain user turn has no equivalent: the server offers no way to prune an image there. The difference matters on models with preserved thinking, such as Claude Fable 5.1 and Sonnet 5.5+, because a client that deletes an already-sent image invalidates the `thinking` blocks after it.